A private equity associate dreads receiving a finished valuation only to spot a bad assumption near the top. She would rather check the work as it grows.

The dcf-model skill in Anthropic's financial-services repository tells Claude not to build a discounted cash flow model end-to-end, and to confirm with the user at five points. After data retrieval, Claude shows the raw inputs block: revenue, margins, shares and net debt. After revenue projections, it shows the top line and growth rates. Next comes the full free cash flow schedule, then the WACC (discount rate) calculation with its inputs. Finally, after terminal value and present value, it shows the equity bridge (EV → equity value → per share) before building sensitivity tables.

The skill's reason is that a wrong margin assumption discovered after the sensitivity tables exist means rebuilding everything downstream.